**The Verification Portal on Claude Platform on AWS and Anthropic-managed Google Cloud**

The Verification Portal behaves differently by platform during setup of Enterprise Frontier Safeguards (EFS), which is in beta. On Claude Platform, its prompts ask how each organization is used. On Claude Platform on AWS and on Claude Models on Google Cloud (Anthropic managed), the portal leaves that question out. A company on either of those two platforms gets its organization set to internal use or customer use by asking its account team or by contacting support.